**For a long-running agent on the Claude API, I figured I have to pick one of context editing, compaction or memory. Which one wins?**

You don't have to choose just one; many long-running agents use all three, because each does a different job. Two of them work within a session. Context editing prunes stale turns by clearing old tool results and thinking blocks. Compaction summarizes earlier context when the conversation is near the context window limit. The third, memory, works across sessions: Claude reads and writes files in a memory directory, so state persists after a conversation ends. Stale clutter points to context editing, an approaching limit points to compaction, and anything needed in a later session belongs in memory.